Anthropic's on-demand webinar "Claude Science AMA: How to accelerate scientific discovery" lists three things that viewers will learn. The first is why Anthropic built Claude Science, its AI workbench for scientific research, and what problems it solves for scientists. The second consists of live demos on how Claude accelerates scientific discovery. The third is what it takes to get started, with tutorials and best practices.